**Q: We have no legal research connector hooked up. When the litigation-legal `/chronology` skill works out a deadline anyway, will there be a big warning banner at the top?**

No standalone banner is emitted. When no research connector is reachable and Anthropic's `/chronology` skill is computing deadlines or citing rules, it tells Claude to record that fact in the **Sources:** line of the reviewer note. The reviewer note is defined in the `## Outputs` section of the litigation-legal plugin's CLAUDE.md file. A reviewing lawyer who wants to know whether deadlines or rule citations were produced without a research connector should therefore look at that line of the note.